The owner of a small machine shop remembers the customer asking for prices at several order sizes, yet the inquiry record holds only one. The package also gives two conflicting values for a field that affects the price.

Claude for Manufacturing's quote-build skill covers both problems. When the intake form's `quantities` has only one entry but the ambiguous register, the form's list of unclear or conflicting items, shows that quantity breaks were requested, Claude quotes what is there and states plainly that the breaks were not captured. It never invents the missing quantity points.

When `ambiguous_register` carries an entry on a field the quote depends on, Claude quotes against one value, names which one, and states the other explicitly rather than silently picking. The skill describes this as the same discipline the intake form applies to a customer's conflicting statements.